An engineer turned product manager, Sanjay, drafts a comparison of his company's helpdesk tool with a rival's. It waves away the rival's best features and spends two pages on how cleanly his own backend is designed.

Two tips in the competitive-brief skill of Anthropic's product-management plugin (repository anthropics/knowledge-work-plugins) apply to this draft. The first is to be honest about competitor strengths, because dismissing competitors makes the analysis useless. The skill adds elsewhere that a comparison that always shows you winning is not credible. The second is to focus on what matters to customers, not what matters to product teams: "Customers do not care about architecture elegance."

Sanjay would revise by stating where the rival excels and what its customers praise, and by replacing the backend pages with the capabilities buyers weigh.